A delivery lead at a travel company remembers her last launch slipping when a missing dependency appeared days before release. With an agent project starting, she wants problems found sooner and an early sense of whether the scope is sensible.

Anthropic's forward deployed engineering (FDE) team uses the Agent Requirement Document (ARD) for this. The ARD resembles a product requirement document and comes out of discovery. In its December 7, 2026 agent playbook, the team says that surfacing risks and dependencies in each ARD section during discovery gives each one an owner and time to be resolved alongside the build. The same issues found the week before go-live typically push the timeline out.

The draft also indicates early whether the scope is too narrow to scale or too wide to be technically feasible. By the end of discovery, it is the working document that agent design starts from.